A single Claude Agent SDK session can have a main transcript as well as subagent transcripts and sidecar files, and a `SessionStore` backend has to keep them apart. The SDK distinguishes them with a suffix on the key that mirrors the on-disk layout, such as `subagents/agent-<id>`. When no suffix is defined, the main transcript is meant. That suffix is the `subpath` field of `SessionKey`, and your adapter should handle it as an opaque string that forms part of the key.